**Adding review-only rules without any setup**

A team that wants to give Claude rules meant specifically for reviewing GitHub pull requests has nothing to configure. One file placed at the root of the repository is enough, because Claude finds it there automatically. In Code Review for Claude Code, which Team and Enterprise organizations can enable, that file is named REVIEW.md, and its rules supplement the default correctness checks.